**Our agents only have permissions we granted through normal access controls. That stops misuse, doesn't it?**

Not according to Anthropic. Its guide "Zero Trust for AI agents" says traditional access controls won't prevent agents from misusing legitimate permissions. Agents have the autonomy to interpret goals, select tools, and execute multi-step operations, and a permission that was properly granted can still be put to the wrong use. The guide makes a related point about monitoring: it needs to account for attacks designed to succeed through persistence rather than exploitation. In Anthropic's view, then, neither conventional access control nor monitoring that looks only for exploitation covers the risks that come with deploying AI agents.